**`--budget null` and its SDK equivalents**

`--budget null` is how the CLI removes the budget from a Claude Managed Agents (beta) session, an irreversible step for that session. The same session update is written elsewhere as follows:

- JSON: `"budget": null`
- TypeScript: `budget: null`
- C#: `Budget = null`
- Ruby: `budget: nil`
- Java: `.budget(Optional.empty())`
- Rust: `.budget(Nullable::Null)`
- Go: `Budget: param.NullStruct[anthropic.BetaManagedAgentsBudgetLimitParam]()`
- PHP: `requestOptions: ['extraBodyParams' => ['budget' => null]]`

None of these forms can be undone, since a session that loses its budget cannot be given another.